Hoping to save a step, the developer of a conference-schedule planner attaches a fresh screenshot whenever Claude changes or opens a tab. The Claude API rejects those requests with `invalid_request_error`.

Four members of the browser use tool (`browser_toolset_20260801`) manage tabs: `new_tab`, `switch_tab`, `close_tab` and `list_tabs`. The API renders their successful results from the `browser_state` block, so `content` must be that one block, with no image or text beside it. A `new_tab` result also needs exactly one `tab_opened` entry, matching the active tab:

```json
{
  "type": "tool_result",
  "tool_use_id": "toolu_01EgTXj1FjE2FCTt2zNFWLao",
  "toolset_name": "browser",
  "content": [
    {
      "type": "browser_state",
      "tabs": [
        { "tab_id": "tab-1", "title": "Documentation", "url": "https://example.com/docs" },
        { "tab_id": "tab-2", "title": "Pricing", "url": "https://example.com/pricing", "active": true }
      ],
      "state_changes": [{ "type": "tab_opened", "tab_id": "tab-2" }]
    }
  ]
}
```

A failed tab call is different: it returns `is_error: true` with error text and no `browser_state`.